**Giving background sessions the same network setup everywhere**

Ingrid administers developer workstations. Her onboarding guide tells people to paste `export` lines for the proxy and certificates into their shells, and she keeps getting tickets about Claude Code tasks that fail once sent to the background.

Claude Code background agents (`claude agents`, `--bg`, `/background`) run under one shared supervisor process that inherits the environment of the first shell to start it, so shell exports arrive only by chance. The same variables belong in the `env` block of `~/.claude/settings.json` or of managed settings:

```json
{
  "env": {
    "HTTPS_PROXY": "http://proxy.example.com:8080",
    "NODE_EXTRA_CA_CERTS": "/path/to/ca-cert.pem",
    "CLAUDE_CODE_CLIENT_CERT": "/path/to/client-cert.pem",
    "CLAUDE_CODE_CLIENT_KEY": "/path/to/client-key.pem"
  }
}
```

Settings are the only configuration that reaches every background session on every machine. Anthropic-hosted cloud sessions are a separate case: there, Claude Code ignores these variables when they come from a settings file's `env` block.